Allow-all egress in Claude Tag is configured as a `*` domain entry. The entry admits requests from a channel session's sandbox to any host on the ports that the entry lists, and those requests still travel without credentials. It does not open everything: in an Anthropic-hosted environment, private and internal network addresses and cloud metadata endpoints remain blocked even when the `*` entry is in place.